A customer of a recipe-translation service stopped paying for Claude usage through the service, then approved it again a week later. The status reads `connected`, but a background worker's calls are still refused. The worker holds the token saved at the first sign-up.

In linked billing on Claude Platform OAuth (in beta), a customer's access token works only for the connection that issued it. A connection is the record tying the customer's Claude organization to one of the app's user profiles. Once it ends, a request with its token can get 403 `user_profile_billing_not_authorized` or `401 authentication_error`, even when the customer has since linked again.

Linking again doesn't revive the old token. The service should replace the stored token with the new connection's access token and have the worker send its requests with that one.